**TLS certificate pinning for Claude apps gateway**

Certificate pinning is how the Claude Code CLI recognizes a Claude apps gateway, the self-hosted service it signs in through. On first connect, the CLI fingerprints the gateway's TLS leaf certificate and pins it per hostname. It checks the pin again during sign-in, on silent session refreshes, and on managed-settings fetches. Inference requests use standard TLS validation without the pin. Requests routed through an HTTPS proxy skip the pin check, so add the gateway host to `NO_PROXY` to keep them direct.